The Claude API's memory tool, available on Claude 4 and later models, supports a pattern called just-in-time context retrieval. In this pattern an agent does not load every relevant piece of information at the start. It writes what it learns into memory files and reads a file back when the need arises. The active context therefore stays centered on the task at hand, which is important in long-running sessions whose accumulated information would otherwise overwhelm the context window.